A solo developer runs a small birdsong-identification app and has a personal Claude key scoped to her whole organization, with no single workspace attached. She wonders whether naming a workspace in her Terraform provider block would cut her off from organization-wide resources.

The Anthropic Terraform provider handles such a key according to the block. Without `workspace_id`, a personal or service account key scoped to the organization counts as an organization-level credential. With `workspace_id`, the key acts in the named workspace, and it can also manage the organization resources that accept this kind of key.

```hcl
provider "anthropic" {
  organization_id = "00000000-0000-0000-0000-000000000000"
  workspace_id    = "wrkspc_00000000000000000000000"
}
```

Setting the argument therefore gives her the workspace while keeping those organization resources within reach. Two limits remain: only organization resources that accept the key are covered, and the provider errors out if the key can't use the named workspace.